# Welcome Letter to a New Engineer on a Claude Managed Agents Team

Some of our older code works around gaps that Claude Managed Agents closed on June 30, 2026. Here are four patterns you will meet, and what to write in their place.

You will find near-duplicate agents that differ only in a system prompt. They date from before session overrides. Since that release, session creation has accepted `agent` with `type: "agent_with_overrides"`, which replaces the model, system prompt, tools, MCP servers or skills for that one session. The stored agent stays exactly as it was.

Our chat view shows a spinner until a whole message lands. The same release let a client opt in to previews by adding the `event_deltas[]` query parameter to `GET /v1/sessions/{session_id}/events/stream`. The stream then carried `event_start` and `event_delta` events, which previewed an agent message's text while it was being generated. The complete `agent.message` event still arrived afterward.

The session browser keeps its own stack of visited cursors to power a Back button. `GET /v1/sessions` began returning a `prev_page` cursor next to `next_page` that day. There is one detail to remember: the cursor goes back to the API under the parameter name `page`.

Finally, a timer job asks repeatedly whether scheduled runs have failed. Webhooks were extended on June 30, 2026 to the agent, deployment and deployment run lifecycle, so a failed scheduled run, a paused deployment or a newly published agent version could be handled without polling.

Please start with the Back button, since it is the smallest of the four changes.